Marta, a data engineer, starts a long pipeline refactor on a remote server from Claude Desktop, closes her laptop, and goes to lunch. She keeps reopening the lid to see whether Claude is stuck on a question or already done.

In a Claude Desktop SSH remote session, the Claude Code engine runs on the host, so the alert should come from the host too. Hooks are commands that the engine runs on the host when certain events occur. They can tell Marta that a turn (Claude's work until it finishes responding) is waiting at a permission prompt, has finished, or has failed with an API error. The hooks also run while Claude Desktop is disconnected, so her closed laptop doesn't silence them. She puts an alert script on the host and registers it for the `Notification`, `Stop`, and `StopFailure` events in her `~/.claude/settings.json` there.